**Q: Brand-new part, zero history. Leave the annual volume blank?**

A: Don't leave it blank; say what you don't know. The supplier-quote-request skill in the Claude for Manufacturing plugin covers this in its bid-comparability reference: where usage history is unavailable or the part is new, the request should say so rather than omit the volume. It offers this sample wording: "New part, no usage history, initial order 500, annual volume not yet established". A supplier can price against a statement like that. Silence gives the supplier nothing to price against, and the reference warns that the supplier will then assume the worst.